**"Testing and Build" in the mcp-builder Node/TypeScript checklist**

"Testing and Build" is the last group in the quality checklist of the Node/TypeScript guide in Anthropic's mcp-builder skill, which serves projects already on v1 of `@modelcontextprotocol/sdk`. It lists five checks for a Model Context Protocol (MCP) server: the build completes successfully without errors, `dist/index.js` is created and executable, the server runs, all imports resolve correctly, and sample tool calls work as expected. The two commands it names are:

```bash
npm run build
node dist/index.js --help
```